# Worked example: the Claude Code plugin that wouldn't turn off

Priya, a developer, tells her administrator that she disabled a plugin in her personal Claude Code settings file, `~/.claude/settings.json`, but it loads in every session. Her company distributes plugin policy through managed settings, the organization-controlled configuration that every machine reads.

**Step 1: Ask Claude Code why.** The administrator has Priya list her plugins:

```
claude plugin list
```

For the plugin in question, the output includes this text, along with the settings source responsible:

```
Disabled in ~/.claude/settings.json but still loads
```

Running `/plugin` inside Claude Code would have displayed the same message and the same source, so either command answers the question.

**Step 2: Interpret the result.** Disabling a plugin in the user's settings file doesn't guarantee it stays off, because another settings source can re-enable it. In Priya's case, the named source is the company's managed policy. Its `enabledPlugins` key, which names the plugins to install and enable, has an entry that force-enables this plugin. A managed entry is only one possible cause, which is why the reported source matters more than a guess.

**Step 3: Confirm the managed source is present.** Priya opens Claude Code in a terminal and runs `/status`. Among the setting sources it lists, she sees `Enterprise managed settings`, which confirms the managed source loaded on her laptop. Had that line been absent, the managed source would not have loaded, and the administrator would have had a different problem to investigate.